Whether you can skip linking comes down to who created the user profiles, the records behind the IDs that attribute requests to end customers. If your organization on the platform created them itself, two platforms ask you to link nothing first. If another organization created them, the no-link rule doesn't apply. The two platforms are Claude Platform on AWS and Claude Models on Google Cloud (Anthropic managed), and each hosts user profiles in your organization there.